**The `sed` command for extracting frontmatter**

Anthropic's `plugin-settings` skill, which covers `.claude/plugin-name.local.md` settings files for Claude Code plugins, extracts a file's YAML frontmatter in bash with a single `sed` command. The command selects the lines between the `---` markers, deletes the marker lines themselves, prints what remains, and stores the result in the variable `FRONTMATTER`.

```bash
FRONTMATTER=$(sed -n '/^---$/,/^---$/{ /^---$/d; p; }' "$FILE")
```